A museum's exhibit team moves a Cowork session from one exhibit's cost code to another's, and the developer's chargeback table never changes. His sync stores tags once, the first time it sees a session.

On a Compliance API local session (tags require an eligible Claude Enterprise organization), `tags` reflects whatever was sent with the latest retained Claude API call. A new code appears only after the session makes its next call, and the Activity Feed records no event for the change. The fix is to poll the list with `updated_at.gte`, overlapping each window by starting a few minutes before the previous run began:

```bash
curl --fail-with-body -sS \
  "https://api.anthropic.com/v1/compliance/apps/sessions/local?updated_at.gte=$WINDOW_START" \
  -H "x-api-key: $ANTHROPIC_COMPLIANCE_ACCESS_KEY" \
  -H "anthropic-version: 2026-10-21"
```

Deduplicate on `id` and overwrite the stored tags with the newest values.